**One folder, one branch, one Claude Code instance**

Total isolation between parallel Claude Code instances comes from a one-to-one layout. Feature A gets a folder containing the whole codebase on a branch named `feature_a`. Feature B gets a second folder, equally complete, on `feature_b`. A different Claude Code instance runs in each folder and works on that copy of the files. The folders in this layout are Git worktrees, each of which is tied to a branch of its own.